# Code review: a Python image-captioning call on Amazon Bedrock

The pull request adds a client for Claude Opus 4.6 on Amazon Bedrock's `bedrock-runtime` endpoint, using Anthropic's Python SDK. A follow-up will attach batches of product photos. The submitted code:

```python
from anthropic import AnthropicBedrock

client = AnthropicBedrock(aws_region="us-west-2")

message = client.messages.create(
    model="us.anthropic.claude-opus-4-6-v1",
    max_tokens=256,
    messages=[{"role": "user", "content": "Hello, world"}],
)
```

**Comment 1: the `us.` prefix costs extra.** This prefix selects a regional endpoint (CRIS), which keeps traffic routed through a specific geography. Regional endpoints are what data residency and compliance requirements demand, and they carry a 10 percent premium over global endpoints for Claude 4.5 and later models outside AWS GovCloud. Nothing in this project needs regional routing, so change the prefix on the base model ID to `global.` and leave the client as is:

```python
model="global.anthropic.claude-opus-4-6-v1",
```

**Comment 2: pin the SDK.** Install with `pip install -U "anthropic[bedrock]<2"`. Models numbered 4.6 or lower don't support API version `2026-10-21` on Bedrock, and the latest SDK sends it by default, which can return a 400 error.

**Comment 3: the design notes assume 200k tokens.** That figure belongs to Claude Opus 4.5, Claude Opus 4.1, Claude Sonnet 4.5 and Claude Haiku 4.5. Claude 4.6 and later models, this one included, get a 1M-token context window on `bedrock-runtime`.

**Comment 4: add a size check before the photos land.** A Bedrock request payload may not exceed 20 MB. With many images in one request, that byte limit might arrive ahead of the token limit.